**Q: A-2201 has zero open support tickets in the Agent SDK workshop's account-intelligence breakout, so my agent can skip the ticket data for that account, right?**

No, the decisive signal for A-2201 (Pelledryn Data Sciences) is in that data. In this breakout of Anthropic's Agent SDK workshop (anthropics/agent-sdk-workshop), `tickets.json` contains interaction INT-0917, a February 4 email from the account's day-to-day owner, Sarah Vance. It reads: "David Oyelaran announced yesterday that he's leaving Pelledryn Data at the end of the month. He's been our exec sponsor for the platform since we brought it in." An agent that reads only the account record in `customers.json` sees positive metrics and misses the executive sponsor's departure entirely.